Get External Key in the Claude API (`GET /v1/organizations/external_keys/{external_key_id}`) answers with a CMEK external key config. An example 200 response has nine top-level fields: `id`, `attachment`, `created_at`, `display_name`, `geo`, `provider_config`, `type`, `updated_at` and `user_profile_id`.

```json
{
  "id": "ekey_01SDCCSbTxrXDpWc1phhtcfK",
  "attachment": {
    "type": "attached"
  },
  "created_at": "2024-10-30T23:58:27.427722Z",
  "display_name": "prod-us-key",
  "geo": "us",
  "provider_config": {
    "kms_arn": "arn:aws:kms:us-east-1:111122223333:key/abcd1234-5678-90ab-cdef-000011112222",
    "type": "aws",
    "region": "us-east-1",
    "role_arn": "arn:aws:iam::111122223333:role/anthropic-cmek"
  },
  "type": "external_key",
  "updated_at": "2024-10-30T23:58:27.427722Z",
  "user_profile_id": "uprof_01SDCCSbTxrXDpWc1phhtcfK"
}
```